**Q: I'd been treating Fable and Mythos as interchangeable for availability. If AWS has no Mythos task budgets, Fable is out too, correct?**

No, the two families have separate footprints. Claude Platform on AWS lists Claude Fable 5.2, Claude Fable 5.1 and Claude Fable 5 for task budgets (beta), while listing no Mythos model.

Those three Fable models are also listed on the Claude API, both Claude Models on Google Cloud offerings (Anthropic managed and Google managed) and Microsoft Foundry (hosted on Anthropic). The single platform without Fable for this feature is Microsoft Foundry (hosted on Azure), which lacks Mythos too. On AWS, then, a Fable model can receive an advisory token budget for its agentic loop through the Messages API's `output_config.task_budget`, with the `task-budgets-2026-03-13` header.